A team making a design-review app finds a hosted Model Context Protocol (MCP) server for their asset library. Its overview describes tools alongside several other protocol capabilities, and the developer sketches a plan that leans on all of them from a plain Claude API request.

The MCP connector is the beta Claude Platform feature that reaches remote MCP servers directly from the Messages API, with no separate MCP client. Its scope is narrower than the whole protocol: of the MCP specification's feature set, only tool calls are currently supported. The parts of the plan that rely on the server's tools fit, using `mcp_servers` plus a matching `mcp_toolset` in `tools`. The parts that rely on any other MCP capability are outside what the connector currently offers, so the developer should separate them from the plan.